The `--workspace-id` flag names the workspace for a Claude Platform `ant` CLI command, which has to be specified when the credential is a personal or service account key scoped to the organization. Its value must be a `wrkspc_...` ID.

```bash
ant messages create \
  --workspace-id wrkspc_01... \
  --model claude-opus-5-6 \
  --max-tokens 1024 \
  --message '{role: user, content: "Hello, Claude"}'
```

The alternative is the environment variable `ANTHROPIC_WORKSPACE_ID`, which the CLI reads automatically.